**Summary first, answer second**

An internal help-desk assistant could present each reply in stages: a running digest of what Claude is thinking, updated while it comes in, and after that the final response. A developer can build this sequence on the Claude API. Anthropic demonstrates it in a thinking example, and the name to look for is streaming thinking summaries.